**We compare a command string from each tool call against an allowlist, character for character. It's worked since Claude Haiku 3. Any risk on Claude Haiku 5.5?**

There is one: trailing newlines. Claude 4.5 and later models, Claude Haiku 5.5 among them, keep trailing newlines in tool call string parameters. A value that ends in a newline won't equal the same text without one, so an exact comparison written for Claude Haiku 3 or Claude Haiku 3.5 can miss.

Allow for the newline wherever you match those strings exactly. In Python, where `value` is the string parameter from the tool call and `allowlist` is your set of permitted commands:

```python
is_allowed = value.rstrip("\n") in allowlist
```